Membership in a workspace is enough for some Claude Platform users to create a personal API key scoped to it. The same users can create a personal key scoped to the whole organization. In the default workspace, where no member list exists, they can create both personal keys and workspace keys (the legacy type that acts as no one), as admins can. These Developer API key permissions belong to organization developers.